**Reading one chat through the Compliance API**

Claude Enterprise organizations can fetch the content of a claude.ai chat with the Compliance API's Get chat messages endpoint, `GET /v1/compliance/apps/chats/{chat_id}/messages`. The call needs a Compliance Access Key with the `read:compliance_user_data` scope.

The response has two layers. The outer layer describes the chat itself, with fields such as `id`, `name`, `created_at`, `updated_at`, `deleted_at`, `href`, `model`, `organization_uuid`, `project_id`, `user` and `tags`. The inner layer is `chat_messages`, an array of the conversation's messages sorted by `created_at`.

Every element of `chat_messages` has an `id` (for example `claude_chat_msg_01VnBPkLmtj7YdW5QrXKEA8c`), a `role` of `user` or `assistant`, a `created_at` timestamp, and `content`. The `content` field is an array of blocks rather than a single string:

```json
"content": [
  {
    "type": "text",
    "text": "Can you help me draft requirements for our new dashboard feature?"
  }
]
```

A message also lists its files and documents in three arrays named `files`, `generated_files` and `artifacts`. Any one of them can be `null`, so a reader should not assume that an array is there to iterate over.

The meaning of a message's `created_at` depends on who wrote it. On a `user` message, the timestamp records when the person sent it. On an `assistant` message, it records when Claude finished generating the reply, not when generation began.

By default the whole conversation arrives at once: a request without `limit` returns every message in one response. Very long chats can be read in pages by passing `limit`, `after_id` or `before_id`, and the response includes the pagination fields `has_more`, `first_id` and `last_id`.